According to `CLAUDE.md`, the contributor guide of the anthropic-sdk-typescript repository, generated code is what maps an API response to an error. It maps by HTTP status and, where the spec declares error codes, by code. A code that the SDK version doesn't know gets the error for its status. Contributors are told to leave the mapping to the generated code. The error for a status or code is generated from the spec, so nobody hand-writes one, and a new one is a spec change.